**A plugin marketplace on the bootstrap server's origin**

An organization may host a plugin marketplace on the same origin as its Claude Desktop bootstrap server, the HTTPS endpoint that returns per-user configuration. If that marketplace's `allowedPluginMarketplaces` entry sets `credentialKind: "inferenceCredential"`, Claude Desktop sends it the request headers configured for the bootstrap fetch as well. Both kinds are included: the static ones and the ones printed by a helper script. They are defined in `bootstrapHeaders` and `bootstrapHeadersHelper` respectively, keys available from version 1.32885.1.